**HTTP 503 from Update Project Tags**

A `503` response from Update Project Tags, the Claude Admin API method for setting or removing a project's tags, doesn't prove that the write failed. The write may have applied even though the status was `503`. Retrying the request is safe. Update Project Tags is part of the Admin API for project tags, which is in beta for eligible Claude Enterprise organizations.